HackerOne is the service through which Anthropic manages its security program. For users and administrators of Claude Desktop, including Claude Desktop on 3P (third-party mode), it is also the route for reporting security vulnerabilities to Anthropic. Reports are filed with a HackerOne submission form, located at https://hackerone.com/4f1f16ba-10d3-4d09-9ecc-c721aad90f24/embedded_submissions/new.